"Getting to production is the easy part" is one of the Cresta team's best practices from building Conductor, its agent builder on the Claude Agent SDK. By the team's account, the initial build of an agent is only about 20% of the effort. The other 80% is the testing, optimization, and continuous improvement that follows. The team therefore advises designing tooling around the iteration loop, not the launch.